Before submitting AI-assisted work to Model Context Protocol (MCP), an author can check five questions. Have I said that I used AI, and to what degree? Do I personally understand what these changes do? Can I explain why the change is needed and how it fits the project's goals? Where applicable, have I added test cases, scenarios or examples that show the improvement? Have I described in my own words what I tested and where I am unsure? The MCP AI Contribution Policy calls these clear disclosure, human understanding, clear rationale, concrete evidence and the author's own analysis.